**`"document"` and `"query"`: two `input_type` values in Voyage AI retrieval**

`"document"` and `"query"` are the `input_type` values used with `embed()` in Voyage AI's Python library for semantic search, which is retrieval by closeness in the embedding vector space. `"document"` is for the corpus texts you retrieve from, and `"query"` is for the search text.

```python
import voyageai

vo = voyageai.Client()
documents = ["The library opens at nine.", "Parking is behind the building."]
query = "Where can I leave my car?"

doc_embds = vo.embed(documents, model="voyage-4", input_type="document").embeddings
query_embd = vo.embed([query], model="voyage-4", input_type="query").embeddings[0]
```